**Attaching a registered key to a workspace**

*I registered our KMS key on Claude Platform on AWS and gave my role `RegisterKey` and `UpdateKey`. Shouldn't that be enough to put the key on a workspace?*

Those actions manage only the registration, the record that your customer-managed encryption key's ARN is registered. Attaching the key counts as a workspace operation, so it is authorized by `aws-external-anthropic:CreateWorkspace` or `aws-external-anthropic:UpdateWorkspace`.

Your role needs a second set of permissions as well. The principal that performs the attachment must hold these AWS KMS permissions on that specific key:

```text
kms:DescribeKey
kms:Encrypt
kms:Decrypt
```

Give the role the workspace action for the call it makes, plus all three KMS permissions.